**Q: I sent Claude Tag a task and need to leave. Does it stop? Can a teammate take over?**

It keeps going. After you send a request, Claude Tag reacts to your message, posts a brief note saying it has started, and continues working without you.

If the task is in a channel, you aren't the only person who can steer it. Anyone in that channel can join the thread to add context or adjust Claude's plan. Because everything about the task stays in the thread, a teammate can read through it and pick up where you left off.